If a dashboard keeps showing a Safety Case as open after it closed, check which timestamp the polling job filters on. With the beta Safety Cases API from Anthropic (Compliance API), a job that filters on creation time doesn't see what happens to a case after the first read, such as its closing or a Safety Notice, Anthropic's message about it. Even a new case can slip past a `created_at` filter. The timestamp that a Safety Cases polling job should filter on is `updated_at`.